Balancing an agent's autonomy against developer control is the purpose of a four-step process used in JetBrains IDEs. A developer first assigns a task, which may be a simple change or a complex feature. The agent then explores the project by analyzing the codebase for context, and proposes a solution as a plan that the developer reviews before any change is made. Execution and testing come last, with adjustments if needed. The agent that works this way is Junie.